**Tracing Claude Code policy back to its Claude Desktop key**

A `permissions.ask` rule for a pattern like `Bash(curl *)` in a Claude Desktop on 3P Code session comes from an argument-scoped `builtinToolPolicy` rule whose value is `"ask"`. A `strictKnownMarketplaces` allowlist appears when `userPluginMarketplacesEnabled` is `false`. Claude Code's `permissions.blockReadsOutsideWorkingDirectories` derives from the app key `blockReadsOutsideWorkingDirectories`. All three arrive as managed policy, so user and project settings yield to them, while a separately deployed Claude Code policy is able to replace them.